**An approved deploy, triggered at the wrong moment**

A deploy has a real approval on record, so the application's code allows it. Text planted in a build log could still influence when Claude makes that call, or steer it toward one approved step over another. It could likewise affect which entry Claude picks from a list of permitted addresses. What the planted text can't do is defeat the code's checks. This is the risk that remains for async tools on the Claude Messages API, where Claude works on while slow calls run.